A developer who wants a model to take screenshots, click and type on a desktop through the Anthropic Python SDK has to supply the connection to that desktop, because the SDK ships without a driver. A VNC client, a remote-desktop API or xdotool can each serve as that connection. The developer wraps it in a subclass of `BetaAbstractComputerToolset20260801`, imported from `anthropic.tools.computer`, and implements only the tools the backend can perform. All of these tools, which the SDK's identifiers name *members*, reach the API as a single `tools[]` entry, `computer_toolset_20260801`, used with the SDK's beta Messages methods.